# Handoff checklist: Secrets Manager administrator to Claude Console administrator

Federating Idira Secure Workload Access (SWA), the SPIFFE implementation in Secrets Manager, to the Claude API touches two systems. This checklist splits the Workload Identity Federation setup between their owners.

## Secrets Manager administrator

1. Confirm that a trust domain exists, that one of its node groups assigns the workload a SPIFFE ID, and that the SWA Agent runs on the workload's host.
2. Set the trust domain's `jwt.token_ttl` to `3600` seconds or less. Anthropic by default rejects a JWT-SVID (the short-lived JSON Web Token that SWA issues) that lasts longer.
3. Request the trust domain with a Secrets Manager access token in `TOKEN`. Here `acme` stands for the tenant subdomain and `prod.example.com` for the trust domain name.

```bash
curl -sS "https://acme.secretsmgr.cyberark.cloud/api/swa/trust-domains/prod.example.com" \
  -H "Authorization: Token token=\"$TOKEN\"" \
  -H "Accept: application/x.secretsmgr.v2+json"
```

4. Read `jwt.discovery_endpoints.oidc_discovery_url`, cut `/.well-known/openid-configuration` off its end, and hand over what remains as the issuer URL.

## Claude Console administrator

1. Check that you may create service accounts, federation issuers and federation rules. The workload needs one of each.
2. Open the Workload identity page at `platform.claude.com/keys/workload-identity` and click **Connect workload**.
3. Pick **New provider**, followed by **Custom OIDC**. The wizard creates the three resources; sending the same values to the Admin API is the alternative.
4. Enter the handed-over URL as the federation issuer, in `discovery` mode:

```json
{
  "name": "swa-prod",
  "issuer_url": "https://acme.secretsmgr.cyberark.cloud/api/swa/trust-domains/prod.example.com",
  "jwks": { "type": "discovery" }
}
```